**Q: I expected to paste an API key into the MCP tunnel chart's values for programmatic access. What do I set up instead?**

Programmatic access authenticates through Workload Identity Federation (WIF). Begin by registering your Kubernetes cluster's OIDC issuer and creating a federation rule scoped to `workspace:manage_tunnels`. During install, the chart's setup component exchanges the cluster's projected ServiceAccount token through that rule, then fetches the tunnel token itself.

Record the rule's ID, which starts with `fdrl_`, and put it in `values.yaml` along with your organization ID:

```yaml
api:
  wif:
    federationRuleId: "fdrl_..."
    organizationId: "00000000-0000-0000-0000-000000000000"
```

Replace both placeholders with your own values. MCP tunnels on Claude Platform are a research preview, so access must be requested first.